Who puts an edited tool result into the conversation history, you or the SDK? In the Claude API's tool runner (beta), the answer depends on the language. A TypeScript runner handles it: change the tool response in place, and both the assistant message and your changed response get appended automatically, so `pushMessages` is unnecessary. A Python runner leaves the step to you. Hand over the assistant message together with the modified response through `runner.append_messages(message, tool_response)`, which also prevents the runner's automatic append of the original result.